A budgeting app that wants Claude users to join with an account they already hold can let them register, and later log back in, using their Claude account. They can begin on the app's website, in the app itself, or from the company's connector in Claude. The Claude Platform feature for this is signing in with Claude. Because it carries Beta Service status, it might not suit production, and the team should allow for changes to behavior, parameters, and endpoints while the beta lasts.